Sketching firewall rules for a robotics workshop's troubleshooting agent, an engineer plans to block all outbound traffic. Her reasoning is that conversations are saved on the workshop's own machines, so no conversation text needs to travel anywhere.

Half of that is right. With self-hosted Claude Managed Agents, you store each session's transcript, which is its history, yourself. But the server still has to reach its inference provider, the service that answers model calls, and each call carries the conversation so far, including prompts, tool inputs, and tool results.

Her rules must allow that connection. What's retained from those calls follows the provider's terms: the organization's retention agreement and settings with Anthropic for the Claude API, for example, or its agreement with the cloud provider for Amazon Bedrock. Some models add their own data retention requirement wherever they're offered.